A consultant sets up Claude Code in VS Code on a new laptop by following notes she wrote last year. The notes say that picking "Anthropic Console" at sign-in produces an API key. She signs in, goes looking for the new key, and finds that none was made.

Her notes predate Claude Code 2.1.353 (December 18, 2026). That release changed the "Anthropic Console" sign-in in VS Code so that, on most setups, it no longer creates an API key. The wording was "most", so a setup that still produces one is possible.

If she wants a key created, she should pick the other choice, labeled "Anthropic Console (API key)". Her notes need two lines now: "Anthropic Console" for signing in, usually without a new key, and "Anthropic Console (API key)" for creating one.